Priya runs a twelve-person design studio on the Claude Team plan. Her staff have been emailing each other ZIP files of instructions they wrote for Claude, and she wonders whether she must switch something on so they can pass these along inside the app. The feature she wants is skill sharing. Skills give Claude specialized knowledge and workflows, and on Team plans the Skill sharing toggle starts out on. The same default applies to Enterprise plans that haven't set a skills preference. Organizations with HIPAA readiness or other regulated configurations are the exception: there, skill sharing begins off. A default-on Skill sharing toggle is not the whole picture for Priya, because the Share with organization and Share with groups toggles are off by default. As owner, she can review these toggles in Organization settings > Skills.